The networking rules that a veterinary-clinic scheduling assistant started with are now outdated, and its developer wants to retire the old setup. A few overnight runs are still using it.

In Claude Managed Agents, that setup is an environment, and each run of an agent is a session that references one. The Anthropic Go SDK has two retirement calls in its beta namespace. `Archive` makes the environment read-only and lets existing sessions continue, which suits the overnight runs. `Delete` removes the environment, but it works only when no sessions reference it.

```go
// Read-only; existing sessions continue
_, err = client.Beta.Environments.Archive(ctx, environment.ID, anthropic.BetaEnvironmentArchiveParams{})

// Only if no sessions reference it
_, err = client.Beta.Environments.Delete(ctx, environment.ID, anthropic.BetaEnvironmentDeleteParams{})
```

With sessions still attached, the clinic's developer picks `Archive`.